**Deciding which Claude model runs a high-volume job**

Picture a workload with many requests and outputs that can be checked. Anthropic's advice for that case is to try Claude Haiku 5.5 first. Other workloads may land elsewhere, because a team has to ask how capable each candidate is, how fast it responds, and what it costs. Answering those three questions across the whole Claude family is what the Claude Platform calls choosing the right model. For the cost question, the recommended measure is cost per completed task, not price per token.